A developer who wants to run agent tool calls on workers they deploy, using either the Claude API or Claude Platform on AWS, can use self-hosted sandbox workers for Claude Managed Agents. Both platforms offer the feature as a beta. The beta header that applies to it is `managed-agents-2026-04-01`.